The person who handles technology for a ten-advisor office linked the firm's systems to Claude and saw them working, yet a listing during an estate review reports that nothing is installed. The estate-and-tax-brief skill in Anthropic's Claude for Financial Advisors plugin warns Claude about this case. It says the `ListConnectors` tool can answer "No installed connectors found" even in a session with several live, working connectors, and that in some clients it renders a user-facing card rather than returning data at all. The listing can explain a gap but never establishes one, so an empty result means unknown, never "nothing is connected". The skill tells Claude to look for the tools themselves: when a system's tools aren't in Claude's own tool list, it runs `ToolSearch` by the system's own name and uses the names that come back.